**I remember auto mode in Claude Code denying everything once my login token expired. Do I still need to watch for that in long sessions?**

That was the behavior before v2.1.216. Back then, an OAuth token that had expired or been rotated by another session made each classifier request fail, and auto mode denied every checked action with the "temporarily unavailable" message until the token got refreshed. From v2.1.216 on, when a request to the auto mode classifier fails for that reason, Claude Code refreshes the token and retries the request once. A routine token expiry therefore no longer shows up as that auto mode message.